**Q: The messages my app forwards come from logged-in customers. Can my Claude Managed Agents agent treat them as safe?**

No. In Claude Managed Agents (beta), untrusted input is any text that someone outside your team can write, and end-user messages that your application relays fit that definition. So do support tickets, emails, uploads, webpages, search results, repository files, MCP server results, and custom tool results that carry outside text.

The risk is that such text can tell the agent to use a powerful tool it holds, for example `bash` or a tool that uses a credential. Whenever an agent reads from any of these sources, check which tools and which credentials it has.